To keep fresh content flowing to a Home Screen widget that Claude made for you, open the Claude app on your iPhone or iPad at least once a week. This matters when the widget relies on your location, a connected app, or Claude itself, or is fed by a chat or scheduled task. After seven days it no longer reads your location, although a scheduled task behind it may continue until deleted. At about that point new content can stop and the widget can display "Update in Claude." Custom widgets are a beta feature for Pro, Max, and Ultra plans.